Invites in the Claude Admin API have two write operations and two read operations for a Claude Enterprise (claude.ai) organization. `POST /v1/organizations/invites` invites a person, and `DELETE /v1/organizations/invites/{invite_id}` withdraws the invitation before it is accepted; each needs `write:members`. For tracking status, `GET /v1/organizations/invites` and `GET /v1/organizations/invites/{invite_id}` need an Enterprise Admin API key with `read:members`.